**Naming exactly the tools a script should react to**

Omar teaches a programming course and prepares a starter repository for students. He wants a formatter to run for file edits and writes only, and his workaround so far is a script that starts on every tool call and quits early when the tool is wrong.

A Claude Code hook, a handler that runs automatically at a lifecycle event, can do this filtering through its `matcher`. Values with only letters, digits, `_`, `-`, spaces, `,`, and `|` are compared as exact strings on most events:

- `Edit|Write` and `Edit, Write` are equivalent, and each matches either tool exactly.
- `Bash` matches the Bash tool. On `PreToolUse` and `PermissionRequest` it also matches Monitor commands.
- `code-reviewer` matches only that agent type.

Omar uses `Edit|Write` for the formatter. If he later adds a `PreToolUse` check with `Bash`, it will also see Monitor commands.